If a first-draft financial model covers revenue projections but omits a required sensitivity analysis, the agent needs to be told before it revises. During an outcome in Claude Managed Agents (beta), where a session iterates toward a defined result, that information arrives as a written explanation summarizing passed and failed criteria, or confirming that the rubric (the scoring document) is satisfied. The explanation feeds into the following iteration, and the component that writes it is the grader.